Giving Claude a browser from the web or a phone depends on the state of the Claude desktop app. While that app is open and online, Claude can operate the browser housed in it even though the user is on another surface. A web user with no desktop app relies on Claude in Chrome instead. The condition exists because the built-in browser of Claude Cowork is part of the desktop app.